**An allow entry meets a block that the Claude Tag API can't touch**

Allowing a host through a Bundle's domain entry fails if your organization blocks that host with an entry outside the API's reach. The blocking entry might be read-only, or it might sit in one of the Bundles that the API can't change. The Claude Tag API, in beta and available only to Claude Enterprise organizations, responds with status `400` and a message that starts with `match.hosts`. The error code is `credential_host_restricted`.